**Our Zoom meetings sometimes run three hours, longer than the bot's ZAK token lasts. I believe the bot stays in the call anyway. Have I got that right?**

Yes, the bot stays connected. Zoom checks the expiry of a ZAK token (Zoom Access Key, the short-lived credential that authenticates a bot as a specific Zoom user) only at join time. The bot authentication reference in the Zoom plugin from Anthropic's knowledge-work-plugins repository states that a bot already in a meeting remains connected even if its ZAK expires. A token with a typical time to live of 1-2 hours can therefore lapse partway through a three-hour meeting without dropping the bot. The token has to be unexpired at the moment the bot joins.